**Q: What do search results from /legal-builder-hub:registry-browser look like?**

The registry-browser skill in the Legal Builder Hub plugin (anthropics/claude-for-legal) opens its results by saying how many skills it found across how many registries. Each match then shows the skill's name, the registry it came from, its description taken from the SKILL.md frontmatter, and two options: [View full SKILL.md] and [Install]. The skill's template is:

```markdown
## Search: "[query]"

**Found [N] skills across [M] registries:**

### [skill-name]
**From:** [registry name]
**Description:** [from frontmatter]
[View full SKILL.md] [Install]
```

Further matches repeat the same block, one heading per skill.